`--use-anthropic-git-proxy` is an option of the Claude Code self-hosted runner, and its behavior changed in two ways in version 2.1.267. First, the option is now reported to the server when the runner registers. Second, a warning is printed for each session that still clones through the legacy git proxy.